**Q: On Bedrock my agent already has `{ agent_toolset_20260401 = {} }` in Terraform, and I figured memory would be a flag on the provider block. Where does it actually get switched on?**

It goes on the agent. With the Anthropic Terraform provider (`anthropics/anthropic`, in beta) set to `platform = "bedrock"` for Claude Managed Agents on Amazon Bedrock, an agent can use a memory store once this entry is added to its `tools`:

```hcl
{ memory_toolset_20261030 = {} }
```

It's written the same way as the entry you already have. The provider keys each `tools` entry by the tool's type, so the type name `memory_toolset_20261030` is the key and an empty object is the value. Copy the name exactly, including the digits at the end.